**tres-tx-story: the plain-language explanation**

The tres-tx-story skill in the TRES Finance plugin for Claude Code tells Claude to follow its transaction diagram with a short explanation of 3–6 sentences in simple, non-technical language. The explanation covers four points: what happened (the core action, such as a swap, transfer, deposit or stake), who was involved (wallets and contracts), what moved (which assets changed hands and in what direction), and the net result for the organization's wallets.